**`name` in Create Service Account (Claude API, beta)**

`name` is the only required body parameter of `POST /v1/organizations/service_accounts`, the beta Claude API endpoint that creates a service account (a named non-human workload identity). It is a string holding a slug identifier made of lowercase letters, digits and hyphens, with a minimum length of 1 and a maximum length of 255.

```json
{
  "name": "ci-deploy-bot"
}
```

The value has to be unique within the organization. Sending a duplicate returns HTTP 409.